"All shared projects" is the choice on the Webhooks page that an organization owner uses to create organization-wide webhooks again in Claude Security, the vulnerability scanning beta on Enterprise plans. Recreating them is necessary because organization-wide webhooks weren't copied in the move from the earlier version to the new experience, unlike a project's own webhooks, which were copied where possible.